Anthropic's forward deployed engineers help an agent's owner bring the agent into the customer company's existing release process. The result is that changes to prompts, tools, or the model are reviewed, tested against the eval suite, and rolled out in stages, as they would be for any other production system. In some cases, the engineers review these release processes and governance frameworks ahead of the build and recommend changes to adapt them for agent building.